Prompt caching is a Claude feature that reuses computational work from previous requests. When an application sends content that Claude has already processed, Claude draws on the saved work instead of repeating it, which speeds up the response and reduces the cost of text generation. The reuse has limits: the repeated content must match exactly, and the Claude Academy course "Claude with Google Cloud's Vertex AI" gives the cache a lifespan of 5 minutes.